# Troubleshooting: A Design System Won't Move From Standalone Claude Design to Claude

**Symptom.** The results of a move list a design system along with a short reason.

**Who can act.** Anyone with edit access can fix problems with the design system's files or size. Without edit access, ask its owner. An entry labeled "Private," with no name or owner, is a design system you can't open. Organization Owners see this label too, so ask people in the organization to check their own design systems.

**Fix.**

1. Open the design system in the standalone version at claude.ai/design.
2. Find the card titled "Check whether this design system can move to Claude" and click "Check."
3. Fix the listed files using the table.
4. Click "Check again" until the card says "Nothing found in the way."
5. Move the design system the same way you move a project.

| The check reports | Action on those files |
|---|---|
| Too large for an artifact | Shrink or remove |
| With a name an artifact can't use | Rename |
| A kind an artifact can't hold | Convert or remove |
| Can't go in a design system artifact | Remove |
| Can't be opened | Save again, or remove |
| With characters that can't be read | Fix or remove |
| Contents missing | Remove |

The table refers to artifacts because design systems in Claude are artifacts.

**If no reason is given.** The card sometimes says only "Can't move this design system." Click "Download design system" to keep a copy of the files. You can click "Check again" later, and you should contact support if it still can't move. The standalone site closes on December 14, 2026.